**We're an Argo CD shop and one team has only a Linux VM. Is Helm the only way to run the Claude Enterprise MCP tunnel stack?**

Helm is one of several choices. On Kubernetes you can deploy the tunnel stack with Helm, Argo CD, `kubectl apply`, or Kustomize. The team with the Linux host sets up the tunnel with Docker Compose instead.

For the Kubernetes setup, have these tools ready: `kubectl`, Helm 3.19 or later, cosign 3 or later, and OpenSSL 3. Run the commands in bash or zsh. The deployment method affects one later decision, because `kubectl apply` and Kustomize need the **Your own server certificate** option for the stack's proxy, `mcp-proxy`.